**A desktop automation agent fails right after the model swap**

An agent that operates a computer through the Claude API starts receiving 400 errors as soon as its model changes from Claude Fable 5 to Claude Fable 5.2. The likely cause is a `tools` entry of type `computer_20251124`, which escapes that error only on Amazon Bedrock. Repairing it takes two edits: adapt the agent loop to the newer toolset, and declare that toolset, `computer_toolset_20260801`, in place of the old entry.